Marta maintains internal tooling at an engineering firm and has been asked for an inventory of every workspace her colleagues have set up in Claude, oldest first. She wonders where to get the list and whether she must reorder it herself.

The Claude Compliance API keeps its project endpoints under `/v1/compliance/apps/projects`. A GET on that base path is the "List projects" call:

```
GET /v1/compliance/apps/projects
```

It returns project metadata and has filtering capabilities, so Marta can narrow what comes back. Results are sorted chronologically, time ascending, by `created_at`, the project's creation timestamp. The earliest-created projects therefore appear first and the newest last, which matches the order she was asked for without an extra sorting step.